`supplier-escape-to-alternate-source`, the Claude for Manufacturing skill that carries a supplier-caused defect through to a request for quote (RFQ) from alternate suppliers, lists ITAR or export-controlled data among its edge cases. Such data is a blocking gate, and the skill specifies its timing: the gate comes before the RFQ package is assembled, not merely before the package is sent.